**Tool functions: how Claude gets live data and takes action**

An AI application built on Claude often needs two things: access to real-time information and the ability to perform actions. Tool functions supply both. They are Python functions that Claude can call when it needs additional data to help a user.

A tool function needs no special construction. It is a plain Python function, and it gets executed when Claude determines that finishing a task requires extra information. Take a user who asks "What time is it?" In an application that offers a date/time tool, Claude would call that tool to obtain the current time.

The Claude Academy course on Claude with Google Cloud's Vertex AI teaches the idea through a reminder example. Three gaps motivate three tools:

1. Claude needs to know the current date and time, so one tool returns them.
2. Claude isn't perfect at date-time addition, so a second tool adds a duration to a date.
3. The application needs a way to set a reminder, so a third tool sets one.

The first tool delivers real-time information, the second performs a calculation, and the third carries out an action.

A finished Python function does not yet give Claude a working tool. The developer next creates a JSON schema that describes the function to Claude, and after that integrates it into the chat system. The function is the straightforward part. The complexity lies in properly connecting it to Claude's tool-calling system.